An operations engineer for a podcast transcription service runs her own OpenTelemetry Collector with default settings. She wants the Claude API to send traces of its show-notes requests there and plans to enter the Collector's address with port 4318.

That address does not meet the requirements. A Claude API OpenTelemetry destination, the configuration naming where the API delivers spans, needs an OTLP/HTTP endpoint (the OpenTelemetry protocol over HTTP) that accepts protobuf encoding at an HTTPS URL on port 443. The Collector's OTLP/HTTP receiver listens on 4318 by default.

She has two ways to close the gap. One is to set the receiver to accept HTTPS on port 443. The other is to put a load balancer or reverse proxy in front of the Collector. Either way, the URL she gives the destination is an HTTPS one on port 443.